The only developer at a small museum has to sort visitor emails about bookings, school trips and lost property. He has never written a prompt for sorting messages and keeps stalling on an empty file.

The metaprompt recipe in the Claude Cookbook has Claude write a first draft of a prompt, and a ticket classification prompt is one such case. The notebook is `misc/metaprompt.ipynb` in the `anthropics/claude-cookbooks` repository, and it opens in Colab at this address:

```
https://colab.research.google.com/github/anthropics/claude-cookbooks/blob/main/misc/metaprompt.ipynb
```

With a draft in hand, he can compare it against the key components of a ticket routing prompt: the email text inside `<request>` tags, a clearly defined role for Claude as a classification system, a list of valid intent categories, output instructions for a one-sentence summary in `<summary>` tags followed by a label in `<intent>` tags, and a few examples.